**Timeline: from reading a forecast to acting on it**

This sequence follows a student using a report from exam-forecast, the skill in the law-student plugin of Anthropic's claude-for-legal repository that derives study guidance from a professor's past exams.

**First, the likely shape of the exam.** The question-style forecast gives an expected format as some combination of issue-spotters, short answers and policy questions. It labels fact-pattern density as fact-heavy, sparse or mixed. It also reports call style, the way questions are posed: one broad call, multiple specific calls or bullet sub-parts.

**Second, the professor's habits.** Under "Professor hobby horses to watch", the student finds recurring topics, each of which can be noted as appearing in M of N past exams, and trap patterns. A separate list holds topics taught this semester but seldom tested, marked "don't skip, but don't over-weight".

**Third, the caution.** The template closes on `[UNCERTAIN — framing]`. It says "Professors vary. Professors rotate." It adds that a shifting syllabus can push formerly prominent topics into the background and that the exam will include surprises. The report is therefore a heuristic for dividing study time and does not predict the exam.

**Fourth, a choice.** The skill instructs Claude to finish with the next-steps decision tree defined under `## Outputs` in the plugin's CLAUDE.md, adapted to the forecast at hand. Draft the X, escalate, get more facts, watch and wait, and something else are the five defaults, offered as a starting point that can be changed. The user selects an option.

**Afterward, other skills.** The results carry into the rest of the plugin. Outline-builder goes deeper on heavy topics, flashcards produces extra cards for them, and irac-practice takes forecast topics as subject areas for its IRAC practice hypos.